**What happens to an MCP server that isn't ready for the first turn**

Connections to Model Context Protocol (MCP) servers begin as soon as a Claude Agent SDK session starts. Only some servers hold up the first turn, a wait meant to make their tools usable immediately. A server that hasn't finished connecting by then is not dropped: its connection continues in the background, and its tools become available to Claude afterward. The init message, which reports each server's status, marks such a server as `pending`.